**How everyone ends up able to bill the other team**

An administrator who wants only a few cross-team developers to choose their billing team should avoid a shortcut that opens the choice to all members of both teams. In Claude apps gateway on AWS, where each team's spend goes to its own Bedrock application inference profile, that wider access results from skipping the pair's own identity provider group and naming both team groups in a single policy's `groups` in `gateway.yaml`.